A home-renovation estimator spends many turns reasoning about square footage and materials on Claude Opus 5.6. One message is declined and Claude Opus 5.5 takes over. The developer has two worries: the old reasoning in the history might break the request, and it might be charged without being used.

Neither happens. Claude Opus 5.5 is a permitted fallback model of Claude Opus 5.6, and no permitted fallback model can read the thinking of the model that declined. The Claude API drops the thinking blocks that a model can't read, returns no error and doesn't bill them.

The effect to plan for is in the answer. Claude Opus 5.5 replies without the reasoning that Claude Opus 5.6 produced, so a measurement worked out only inside those thinking blocks isn't available to it.